Before a team meeting, a product engineer copies scores from several saved test runs into a slide by hand. She wants one chart that compares only two of her document-search approaches.

The Claude Cookbook guide "Retrieval augmented generation" includes a Python helper for comparing RAG (retrieval augmented generation) methods:

```python
def plot_performance(results_folder="evaluation/json_results", include_methods=None, colors=None):
```

It loads every file ending in `.json` from `results_folder`. A file that is not valid JSON, or that has no `name` field, is skipped with a printed warning. The filter is this line:

```python
if include_methods is None or data["name"] in include_methods:
```

With `include_methods=None`, all named results are kept. Passing a list of two names limits her chart to those results. A result is also dropped if it lacks any of `average_precision`, `average_recall`, `average_f1`, `average_mrr` or `end_to_end_accuracy`. The bar chart is sorted by end-to-end accuracy.